After eight months away from his RPG Maker MZ project, a retired surveyor named Anselm opens the harbor town he built and cannot remember how it works. Characters stand everywhere, several paths lead off the edges, and he has forgotten what triggers in which corner. He wants a guided tour of this one place before touching anything.

Living World Kit Lite for RPG Maker, the plugin by oasis-b, has a slash command for that purpose:

```
/explain-map
```

Its listing says that `/explain-map` walks through one map of the RPG Maker project, with its events, its exits and what happens where. The command works on a single map, which suits Anselm's harbor town. For a view of every map and the connections between them, the same plugin offers a different command, `/world-map`.